Some tools that you might connect to Claude Code need things found on your computer: a database socket, files on disk or a browser. For these, choose a Model Context Protocol (MCP) server that runs on the same machine instead of a service that Claude Code contacts through a URL. Claude Code starts such a program itself, as a subprocess. This kind of server is called a local stdio server, and the Playwright MCP server is one example.